**My ingestion code measures documents in characters, not tokens. What does Claude Sonnet 5's context window come to in those units?**

Plan on about 2.5M Unicode characters. Claude Sonnet 5 has a context window of 1M tokens, and on the current tokenizer, which arrived with Claude Opus 4.7, that works out to roughly 2.5M Unicode characters or roughly 555k words. These are approximations, so treat them as sizing guides and not exact limits. If your code carries a word-based estimate from older models, revisit it. Models that predate the current tokenizer fit about 750k words into 1M tokens, a figure that overstates what Claude Sonnet 5 can hold.